A history lesson for first graders needs different readings, questions and vocabulary than one for high school seniors. To handle that range, four grade bands (K–2, 3–5, 6–8 and 9–12) each receive their own settings for background knowledge, source types, analysis questions, exit ticket and vocabulary, meant to be applied across the whole lesson. This grade-band guidance lives in the social studies reference file of the `k12-lesson-plan-creation` skill, published by Anthropic in the anthropics/k12-teacher-skills repository on GitHub.